**How long does Claude keep batch data, and when does the clock start?**

*I figured the retention period for a message batch begins when it finishes, and that only the outputs get saved. Did I get that right?*

Neither part is right. With Claude's Message Batches API, both request data and response data are stored, so your prompts are kept along with the outputs. The retention period is up to 29 days, and it is measured from when the batch was created.

In terms of batch fields, count from `created_at`, not from `ended_at`. A batch can take up to 24 hours to process, and that time falls inside the 29 days. After the window closes, results can no longer be downloaded, so schedule your retrieval job against the creation timestamp.